Tomás built a tutoring app in which students work through a semester of chemistry in one long conversation. After many turns the tutor seems to lose what came earlier. Looking at his code, he finds a filter that keeps only the text from each response and discards any block type it doesn't recognize.

One of the discarded types in the Claude beta Messages API is the `compaction` block, which contains a summary of previous context in its `content` field. Callers should round-trip these blocks, meaning they copy them from responses into subsequent requests, to maintain context across compaction boundaries.

```json
{
  "type": "compaction",
  "content": "<summary returned in the earlier response>"
}
```

Tomás changes the filter so that any block with `type: "compaction"` is preserved and goes back into `messages` on the next call to POST `/v1/messages`.